A communications coordinator wants her script to publish a weekly team announcement in Confluence as a dated post instead of another page in the wiki tree. She already has working code for pages and wonders how much must change.

Very little, according to the Confluence Cloud REST API reference in the confluence-api skill of Anthropic's claude-tag-plugins repository. Blog posts have the same shape as pages with the resource name swapped. `GET /api/v2/blogposts` lists them with the same params as pages. `PUT` and `DELETE` on `/api/v2/blogposts/{id}` follow the page version rules, so an update sends the version number she read plus one, or it gets a `409`.

One field has to go when she creates a post: unlike a page, a blog post takes no `parentId`.

```
POST /api/v2/blogposts
{"spaceId","status","title","body":{...}}
```